A ski resort posts lift closures to its public signboards through a Go service where Claude has a tool for publishing notices. When the duty supervisor spots a wrong notice coming, the service rewrites `runner.Params`, hoping to cancel it. The notice appears on the boards anyway.

This is how the beta tool runner in the Claude API Go SDK (`BetaToolRunner`, `toolrunner` package) works. A change to `runner.Params` reaches only later requests. Tools that Claude has already asked for are still run, and the runner appends the assistant message and the tool results.

To block a notice, the supervisor's check goes at the top of the publishing tool's handler, before anything is posted. Returning an error there means the work never runs, and Claude receives a `tool_result` with `is_error: true`. The check has to tolerate parallel calls, since handlers for one turn run concurrently.